A company that accesses Claude via AWS AI Factories may have a question about its agreement with Anthropic rather than a problem with the service. AWS Support and the AWS account team cover service issues for that company, but a question about the Anthropic agreement has a separate contact: the company's Anthropic account team.